Environments in Claude Managed Agents (beta) are reusable: you define the sandbox configuration one time and refer to it by ID whenever a session starts. In the Python SDK, that ID is passed as a string in `environment_id`. Reuse covers the configuration only. Every session receives a separate, isolated sandbox in the form of a fresh Linux container, even when several sessions point to the same environment.

```python
session = client.beta.sessions.create(
    agent=agent.id,
    environment_id=environment.id,
)
```